A network engineer drawing a data-flow map for a rollout lists one arrow out of the laptop: prompts to the model provider. The map is incomplete. In Claude Desktop on third-party (3P), Chat conversation content leaves the device by these routes:

- Inference requests to the configured provider
- Web search queries to the configured search backend, and web access that the egress configuration allows
- Sandbox network access
- Connector tool calls permitted by the `toolPolicy` configuration and the user's approvals
- Telemetry to the organization's own collector, if content capture is enabled
- Zip files that users export, if export is turned on, and any copy the administrator makes
- Memory dumps that Windows Error Reporting can upload
- The hooks and mods of a plugin that the conversation loads, which receive prompts and tool results

Each route needs its own arrow.